**Three checkpoints for a Claude Office add-in manifest, compared**

A manifest built with Anthropic's claude-for-msft-365-install plugin, the XML file that deploys the Claude Office add-in, is checked at three points. They look at different things and respond differently.

| Checkpoint | What it examines | Response to a problem |
|---|---|---|
| `build-manifest.mjs`, key names | The names in `key=value` arguments | An unknown key fails hard |
| `build-manifest.mjs`, values | The shape of each value | A warning, with no block |
| `office-addin-manifest validate` | The generated manifest file | Passing does not ensure the upload works |
| Microsoft 365 Admin Center | The uploaded manifest | May reject or ignore it |

The build script is strict about names and lenient about values. It only gives shape hints for values because an organization's infrastructure may look different from what the script expects, so an unusual value draws a warning and does not stop the build.

The second checkpoint runs on the finished file:

```bash
npx --yes office-addin-manifest validate manifest.xml
```

Admin Center comes last, and it can refuse or disregard a manifest that the validator passed. The plugin's procedure in that case is to match the symptom to its fix, make the change directly in `manifest.xml`, and validate once more.

One such symptom is the error "An add-in with this ID already exists". It arises because the template behind the generated manifest holds the ID of the marketplace install. Putting a fresh UUID in place of the text inside the `<Id>` element resolves it.